**Q: The financial-statements skill in Claude's Finance plugin only does income statements, correct? I need a balance sheet too.**

Not correct. The `financial-statements` skill in the Finance plugin for Claude generates three statements: the income statement, the balance sheet and the cash flow statement. It produces them with period-over-period comparison and variance analysis. The skill is used when preparing a monthly or quarterly P&L (profit and loss statement) or when closing the books, so the balance sheet you need is within its scope. Per the plugin's listing, qualified financial professionals should review all outputs before use in reporting or filings.